**Why analytics cost can fall short of total Claude spending**

An organization with committed capacity will find that summing `amount` or `list_amount` in the Usage and Cost Analytics API (beta) leaves something out. The fee for the commitment is billed separately, and the tokens it covers count as zero. Web search on covered requests is still charged at the standard rate, and traffic above the committed capacity is served and priced as standard tier. The covered requests can be identified on the usage endpoint by `service_tier: "priority"`, which marks service under a Priority Tier commitment.